**Naming files for upload to the Claude API**

A name like `reports/q3.txt` is rejected by the Files API because it contains `/`, and a name of 256 characters is rejected for length. Valid names run from 1 to 255 characters. Besides `/`, they must avoid `\`, `*`, `?`, `|`, `"`, `:`, `<`, `>` and the Unicode characters numbered 0 through 31. Names that fail these checks get HTTP 400, the Invalid file name error.